An open-source maintainer keeps a second terminal open only to rerun one command and see whether her pull request's tests have passed. She would rather see the answer where she types to Claude.

A Claude Code mod can poll the checks on a timer and print the result under the prompt. `$.clock.every` repeats a function, `$.process.run` runs the command, and `$.ui.status` replaces the line under the prompt. `summarize` is her own JavaScript function that turns the JSON output into a few words:

```javascript
on('session.start', async ($, e, next) => {
  $.clock.every(60_000, async () => {
    const status = await $.process.run(['gh', 'pr', 'checks', '--json', 'state'])
    $.ui.status('checks: ' + summarize(status.stdout))
  })
  return next(e)
})
```

The hook returns without waiting for the timer, so the session starts right away. One minute later the first line appears with a `⚠`, the mod's name, and then `checks:` and her summary. It is replaced once a minute after that.